**Preserving what the counterparty received**

The sent versions of a demand letter document what the counterparty actually received, so overwriting one would alter that record. For this reason a sent draft is left untouched, and any revision after sending is saved as a separate file, for example `draft-v2.docx`. The instruction to Claude reads: "Never overwrite a draft that has been sent." It is the versioning rule of `/demand-draft`, a skill in the litigation-legal plugin of Anthropic's claude-for-legal repository.